# Decision guide: choosing a skill for polls, warnings or media on Mastodon

By the account of its Claude marketplace listing, Mastodon Posts Skills - Automations.app spans organic fediverse posts, threads, instance rules, visibility, content warnings, alt text, hashtags, community calendars, polls, conversations, aggregate performance and moderation planning. This guide matches three of those areas to the skill that handles each, using the listing's descriptions.

**If the goal is to ask a community a question,** choose `mastodon-community-feedback-poll`. It prepares a neutrally worded poll draft and a plan for interpreting the poll. Both respect four things: the limits of the instance (the Mastodon server), the semantics of single versus multiple choice, the privacy of participants and self-selection bias.

**If a draft may call for a content warning (CW),** choose `mastodon-content-warning-review`. The warnings it drafts are meant to be accurate and respectful. It is also the skill to use when several questions are tangled together, since it distinguishes CW text from sensitive-media treatment, from local expectations and from true confidentiality boundaries.

**If a draft contains an image or a chart,** choose `mastodon-media-alt-text`. Its three outputs are accurate image descriptions, accessible chart summaries and media notes. It avoids including sensitive details, avoids accessibility omissions and avoids inventing visual content.

**If a draft has an image and may also call for a warning,** the last two skills both apply. The alt text skill writes the image description, while the content warning skill drafts the warning and treats sensitive-media handling as a matter separate from the CW text.